In Anthropic's Verification Portal, **Contact support** is the next click for Enterprise Frontier Safeguards (EFS, in beta) in three cases after a decision:

- The page shows **You're approved** with **Set up organizations** and the company wants EFS.
- The page shows **Setup isn't open for this organization yet**.
- The page shows **Not eligible yet** and doesn't say when the company can apply again.

If a **Not eligible yet** page does state when, the company waits and uses **Apply again**.